**Claude Approvals and its policy file**

Claude Approvals lets an organization decide who has to approve a pull request. The organization makes that decision by writing rules in a policy file, which is `.claude/approvals.yml`. Each rule there can look at which files changed, at details of the pull request, or at a classifier's answer to a question about the change. Claude Approvals is in public beta, and it is offered to organizations on Team and Enterprise plans.